**Onboarding memo: deploying your EFS bucket as our customer**

*From a company that offers Claude to its customers, to one customer who will hold an Amazon S3 bucket for Enterprise Frontier Safeguards (EFS).*

**1. Use the right file.** You may read the CloudFormation template in Anthropic's documentation to see each role's policy. Do not deploy it. Its trust policies set `aws:PrincipalOrgID` to the placeholder `o-xxxxxxxxxx`. Deploy the file that the Claude Console generates.

**2. Pass your user profile ID.** We have the value, which starts with `uprof_`. The template chooses the external ID for Anthropic's roles like this:

```yaml
sts:ExternalId: {"Fn::If": [HasUserProfileId, {"Fn::Sub": "anthropic-efs:${OrganizationId}:${UserProfileId}"}, {"Fn::Sub": "anthropic-efs:${OrganizationId}"}]}
```

With `UserProfileId` filled in, the roles take only calls that Anthropic makes for you. If it is blank, they take calls made for our entire organization, and those can include our other customers.

**3. Check the name of your deployment role.** Any role of yours that needs the bucket should have no `anthropic-efs-` in its name or path. `OnlyThisStacksAnthropicRoles` denies all S3 actions to `role/anthropic-efs-*` unless the role is `anthropic-efs-${RoleDigest}-*` in your account, and `NoAnthropicRoleUnderAPath` denies them to `role/*/anthropic-efs-*`.

**4. Know what leaving involves.** Deleting the stack leaves the bucket policy in place, since `RetentionBucketPolicy` has `DeletionPolicy: RetainExceptOnCreate` and `UpdateReplacePolicy: Retain`. Its statement `NobodyHardDeletesSlabVersions` keeps refusing permanent deletion of versions under `slab/` and `safeguards-data/slab/`. Remove that statement before you try to empty the bucket.